**How would I know whether the review-reputation report saw all my reviews or only some of them?**

The skill's example report states how complete each review feed is. In the worked example for Okonkwo Mechanical, found in the small-business plugin of Anthropic's knowledge-work-plugins repository, Yelp was read from the web and is labeled partial. Its line in the list of inputs reads "Yelp (web, partial)" with a count of 6 and the note "page shows most recent only." The explanation given is that the public page paginates and older reviews were not readable. Google is handled differently: the owner, Ray Okonkwo, downloaded an export of his Google reviews, and the report says that export is complete for the window of Apr 28 to Jul 27, 2026, with 14 reviews in it.